**Do I have to opt in to dynamic workflows on a Managed Agents coordinator?**

There is no opt-in: with the `multiagent_20261001` type in Claude Managed Agents (beta), dynamic workflows are on by default and stay on unless `workflows` is `{"type": "disabled"}`. A workflow run handles work with many pieces, such as hundreds of documents, better than a roster of subagents. The recommended setup keeps workflows enabled and has the coordinator's `system` prompt name the tasks that should start a run. In Python:

```python
lead = client.beta.agents.create(
    name="Engineering lead",
    model="claude-opus-5-6",
    system="For a change across many files, start a workflow run that reviews them in parallel.",
    multiagent={"type": "multiagent_20261001", "workflows": {"type": "enabled"}},
)
```

Give the session a budget when workflows are on. Leave them off if the user rules them out or wants cost kept down.